A portfolio manager with ten minutes before a meeting wants to find where a preview's share price returns came from without reading every citation row. The appendix of a report built with the earnings-preview-single skill, part of the S&P Global plugin, is arranged for that kind of lookup. Its table documents every claim in the report, so the skill has Claude group the rows by section under subheadings. There are six groups: Financials, Valuation, Estimates & Consensus, Transcript Claims, News & Analyst Commentary, and Stock Performance. The manager would go to Stock Performance, while someone checking an executive's quote would look under Transcript Claims. The skill also specifies a smaller font size for the appendix, 10-11px.